**Q: Odd one: I let a token expire on purpose, called my C# MCP server two minutes later, and it still worked. Is `AddJwtBearer` not checking expiry at all?**

It is checking. In an ASP.NET Core MCP server on .NET 10, `AddJwtBearer` downloads the authorization server's signing keys and validates four things on each token: signature, issuer, audience, and lifetime. The lifetime check has a tolerance called clock skew, and by default a token keeps being accepted for five minutes after it expires. Your two-minute-old token fell inside that window.

The MCP authorization guide's C# example narrows the tolerance to 30 seconds:

```csharp
options.TokenValidationParameters = new TokenValidationParameters
{
    ClockSkew = TimeSpan.FromSeconds(30),
    // issuer, audience, and algorithm settings also go here
};
```